**Pre-deployment checklist for a TypeScript service that calls Claude Platform on AWS**

This list is for a service that reaches Claude through Claude Platform on AWS (Anthropic-operated access with AWS authentication and billing) and builds its client with no arguments:

```typescript
import AnthropicAws from "@anthropic-ai/aws-sdk";

const client = new AnthropicAws();
```

1. **Install the package.** Run `npm install @anthropic-ai/aws-sdk`.

2. **Supply both required values.** With an empty constructor, the environment has to hold `AWS_REGION` and `ANTHROPIC_AWS_WORKSPACE_ID`. Constructor arguments are the alternative. The SDK has a default for neither one.

3. **Check which workspace the ID names.** The workspace ID is what directs requests to your Claude workspace, so a service that is deployed to several stages needs the intended ID in each stage.

4. **Work out which AWS credentials will win.** The client tries four places in order: arguments given to the constructor, the variables `AWS_ACCESS_KEY_ID`, `AWS_SECRET_ACCESS_KEY` and `AWS_SESSION_TOKEN`, the shared profile, and finally an assumed role or instance metadata. If the service should run under its instance role, make sure that none of the three earlier places holds credentials.

5. **Build the client during startup.** When the region or the workspace ID is absent, `new AnthropicAws()` throws on the spot and no request leaves the process. Constructing it early surfaces the gap at boot instead of on the first user request.

6. **Verify `ant` scripts separately.** The `ant` CLI does not throw when the workspace ID is missing, so run `ant auth status` to confirm its setup.